**Q: Is there a way in the Zoom Mail API to see what has happened in a mailbox, and another to get the mailbox's own details?**

There is one GET operation for each, according to the Mail reference in the partner-built Zoom plugin for Claude, kept in Anthropic's knowledge-work-plugins repository:

```
GET /emails/mailboxes/{email}/history
GET /emails/mailboxes/{email}/profile
```

The first lists the history of events for a mailbox, and its operation ID is `list_mailbox_history`. It is the only operation under the History tag. The second returns the mailbox profile under the operation ID `get_mailbox_profile`, and it is the only operation under the Mailbox tag. Both paths are relative to the base URL `https://api.zoom.us/v2`.